**Q: I'm new to Zoom development and about to unzip the Android Video SDK 2.5.0 download. I assume it's only a bare library file, with no example code to learn from. Is that right?**

No, there is example code as well. According to the Android versioning reference in the partner-built Zoom plugin for Claude (in the anthropics/knowledge-work-plugins repository on GitHub), the Zoom Video SDK for Android 2.5.0 package includes both `mobilertc.aar` and sample modules. The package that the reference describes is `zoom-video-sdk-android-2.5.0.zip`, internal version `v2.5.0 (37500)`. So when you open that archive, you can look for the `mobilertc.aar` file and for the sample modules that ship alongside it. The reference records these contents for the 2.5.0 package specifically.